**I've copied a user's Claude Desktop folders using my admin account. What permissions should they end up with, and will the user be asked to log in?**

For Claude Desktop on third-party (3P), hand ownership of the copied files to the user, with read and write access. No other user account should be able to reach the application-data directory, the Claude files folder, `~/.claude/`, or `~/.claude.json`. Windows has one exception: leave the access of SYSTEM and the Administrators group in place.

Where users sign in to receive their configuration from a bootstrap server or the Enterprise Admin Console, the app asks for that sign-in one time after the copy. Then have the user check that chats, tasks, Code sessions, and projects show up.